**Logging, error messages, and recordings with a browser service**

A driver that copies its connection string into an error message may be exposing a secret. Logs, tool results, and error text must stay free of both the hosted browser provider's API key and the session's connection URL, since that URL can carry a key. Check also whether the provider records sessions: a recording is one more copy of all that Claude viewed and entered, retained on the provider's terms. Both points apply to hosted browsers under the Claude SDK browser toolset, in beta for Python and TypeScript.